**Troubleshooting: questions during a `preserved-thinking-migration` run**

This entry covers `/claude-api preserved-thinking-migration`, a subcommand of the `claude-api` skill in Claude Code. It repairs code that edits the prefix, meaning the `system` prompt, `tools`, and earlier messages that must stay unchanged for a Claude API `thinking` block to remain valid. Its steps run in the order Scope, Find, Measure, Fix, Report.

**The skill is asking for approval.** It is about to send real Messages API requests, billed at normal rates for the model, and it states the cost first.

**Three requests went out early in the run.** These come from Scope. After checking whether you are affected, the skill uses them to verify that the API reports a deliberate edit.

**You want to know how the edits were located.** Find captures a few of your multi-turn sessions and compares consecutive requests, producing a list of the spots where your code alters the prefix.

**No tool ran during replay.** That is intended. Replays set `tool_choice` to `none` and request only a few output tokens.

**Measurement keeps repeating.** Measure replays sessions with `"drop_block"` to show which conversations lose blocks, on which turn, and why. Fix repeats the measurement after every replacement, each of which uses a pattern from "Change tools or instructions without failing the prefix check".

**No score comparison appeared.** The skill compares scores and token usage, with and without dropped blocks, when the project has an eval.

**You need the outcome.** Report lists causes, the change for each, and before-and-after counts.